Members using Claude Science (beta) in Claude may want to store a personal API key for a site that a plugin lists. A key saved this way is usable only by code running in the cloud. Members can't save keys until an admin allows it, which means going to **Organization settings > Capabilities** and turning on **API keys for plugins**.